Fifteen minutes is the most that a saved change generally needs before it applies, so a newly added address might still be refused shortly after saving. In Claude Enterprise, the delay can be longer for Remote Tools, for the Office add-ins and for any connection that was open already. These timings describe edits to an organization's IP allowlist, the beta control set in the Claude Console for Claude Platform and in claude.ai for Claude Enterprise.